**The Rootly plugin for Claude: skills and commands**

Rootly is one of the plugins listed in the Claude marketplace on claude.com. According to its listing, it covers incident response, alert triage, deploy checks, service health, on-call, communications, and retrospectives. The plugin offers this work in two forms: named skills, each devoted to one kind of task, and slash commands, which are short names that begin with a slash.

Seven skills are included, and their names correspond to the areas the plugin covers:

- `alert-triage`
- `deploy-check`
- `incident-communications`
- `incident-response`
- `on-call`
- `retrospective`
- `service-health`

Several slash commands are aliases, meaning alternative names that point to one of those skills. The `/action` command is an alias for `retrospective`, and `/alert` is an alias for `alert-triage`. Two commands, `/announce` and `/brief`, both lead to `incident-communications`. The `/cover` command is an alias for `on-call`.

A sixth command, `/handoff`, is described by what it does and not as an alias. It prepares a Rootly handoff of one of two kinds: a shift handoff or an incident commander handoff.

The command names do not always repeat the skill names. Someone looking for a post-incident review would reach the `retrospective` skill through `/action`, and someone looking for the on-call skill would use `/cover`.